A backend developer named Tomás has been asked to estimate a feature that archives customer onboarding calls. Before writing tickets, he needs the work broken into stages.

The recording pipeline example in the Zoom plugin, part of Anthropic's knowledge-work-plugins repository, divides automatic ingestion of Zoom cloud recordings into four high-level steps. First, subscribe to recording-related webhooks, the notifications Zoom sends to an app, such as `recording.completed`. Second, when a webhook arrives, fetch the recording files through the recordings endpoints. Third, download those files with authenticated requests, since `download_url` often requires an Authorization header. Fourth, store the files in your own system, for example S3 or GCS, and track their status. Tomás can make each step a ticket, in that order, because each stage works on what the previous one produced.